To allow or block particular sites while Claude works in users' Chrome browsers through the extension, a Team or Enterprise organization configures site allowlists and blocklists. Those lists live in the same place where the extension is enabled or disabled: Organization settings > Claude in Chrome. Enterprise plans start with Claude in Chrome off, and Team plans start with it on. The Claude Cowork built-in browser has its own setting and is managed apart from the extension.